A research agent, in the sense used for Claude Platform tool pairings, is an agent equipped with the web search tool and the code execution tool. Search supplies the sources. Claude then writes Python that processes the data, arranges it in tables or visualizes it. The pattern suits questions with two demands at once: the information has to be current, and the computation over it is nontrivial. A request such as "compare this quarter's earnings across the top five cloud providers" has both properties.